An IT administrator at a small design studio has been asked to connect the team's language model to a service they use daily. She went through the seven official example servers, and none of them covers it. Before writing one herself, she wants to know whether somebody already has.

The MCP Registry is the place to check. Model Context Protocol (MCP) servers let language models securely access tools and data sources, and the official reference servers (Everything, Fetch, Filesystem, Git, Memory, Sequential Thinking and Time) exist to demonstrate core features and SDK usage. The MCP Registry, at registry.modelcontextprotocol.io, lists further servers published by companies and by community members. She can visit https://registry.modelcontextprotocol.io/ and look for a server for the studio's service there.